Between two calls, a solo advisor has five minutes and wonders how much she has to gather before starting a check of a family's investments. The portfolio-rebalance-review skill in Anthropic's Claude for Financial Advisors plugin has a single required input: the client or household name. Everything else is optional. She can say which accounts to include. She can supply the model portfolio or the IPS (investment policy statement) targets if they aren't on file. She can also state whether she wants analysis only or a full rebalance prep. If she only wants to see how the portfolio sits today, she gives the name and adds that analysis only is enough.